**Do the Console's monthly-review numbers include our agents?**

*I'm preparing a spending review from the Claude Console, and we recently started using Claude Managed Agents. Must I add session usage on top of what the spending pages show? A per-agent split would be nice too.*

Nothing needs adding. Session usage from Managed Agents (beta) already counts toward your organization's totals on two Console pages:

* **Usage:** `platform.claude.com/spending/api-usage`
* **Cost:** `platform.claude.com/spending/cost`

For the split, open the **Usage** page and set **Group by** to **Agent**. That view breaks token usage down for each agent.